Advisor support (beta), which lets an executor model consult an advisor model mid-generation, covers these models on both the Claude API and Claude Platform on AWS:

- Claude Fable 5.2, 5.1 and 5
- Claude Opus 5.6, 5.5, 5, 4.8, 4.7 and 4.6
- Claude Sonnet 5.6, 5.5, 5 and 4.6
- Claude Haiku 5.5 and 4.5

Within either platform, the Messages API list matches the Managed Agents list exactly. Executor and advisor still have to form a valid pair.